Key registration is the step that precedes attaching a customer-managed key (CMEK) to a Claude Platform workspace. You create the key in your organization's key management service and then register it with Anthropic, which will use it to encrypt your data. AWS KMS, Google Cloud KMS and Azure Key Vault each come with a separate setup guide that covers creation and registration. Once that work is finished, you return to the Claude Console to attach the key, which is a permanent action.